**Q: Tunnels API: which endpoints make a tunnel and get or change its token? Is fetching the token a GET?**

Revealing the token is a POST. The Tunnels API for MCP Tunnels (private beta), on `https://api.anthropic.com`, offers these operations:

- Create a tunnel: `POST /v1/tunnels` with the JSON body `{}`
- List tunnels: `GET /v1/tunnels`
- Reveal the tunnel token: `POST /v1/tunnels/{id}/reveal_token`
- Rotate the tunnel token: `POST /v1/tunnels/{id}/rotate_token`

All of them require the bearer token, version and beta headers, as in this create call:

```shell
curl -X POST https://api.anthropic.com/v1/tunnels \
  -H "Authorization: Bearer $API_TOKEN" \
  -H "anthropic-version: 2023-06-01" \
  -H "anthropic-beta: mcp-tunnels-2026-02-24" \
  -H "Content-Type: application/json" \
  -d '{}'
```

Securing the tunnel token is your organization's responsibility.